**Isn't the `ce-plugins-2026-09-01` beta header mandatory for Plugins API calls? I saw a request that lists plugin versions without it.**

It's optional. List Plugin Versions in Anthropic's Plugins API accepts `anthropic-beta: ce-plugins-2026-09-01` but does not require it. The rule to remember is the other half: if you leave that beta header out, the request must include the `anthropic-version` header. This call omits the beta header and sends a version instead:

```bash
curl https://api.anthropic.com/v1/organizations/plugins/$PLUGIN_ID/versions \
    -H 'anthropic-version: 2026-10-21' \
    -H "Authorization: Bearer $ANTHROPIC_API_KEY"
```

A request with neither header breaks the rule. The Plugins API is available to Claude Enterprise organizations only, and not to those with HIPAA readiness enabled.